Dmitri, a data engineer, wrote a guard script to stop Claude Code from running commands against a shared warehouse. It prints "not allowed" and ends with `exit 1`. The commands run anyway, and a `<hook name> hook failed` notice shows up in his terminal transcript.

The script is a `PreToolUse` hook, which Claude Code runs before a tool call. A hook that exits with a code other than 0 or 2 while its stdout is plain text or empty is a non-blocking error. So is a hook that fails to start. The action proceeds, and the notice is the sign that a `PreToolUse` hook failed while the call went through.

To refuse a command deliberately, Dmitri should exit 2. The exception to proceeding is a hook whose failure blocks the action, such as one with its `onFailure` field set to `"block"`, which suits a guard that might crash.